Reading a file of test cases shows the prompts and their expected answers, but guessing who produced those answers, or whether current users still send similar requests, is not safe. Both points need an answer from the owner of the Claude application. Expected outputs may be human-written, human-verified or a model's outputs, and the specific model matters. `/claude-api build-eval` therefore puts representativeness and output origin to the owner as direct questions.